On the Claude API and on Claude Models on Google Cloud (Anthropic managed), the only two places for which this is documented, the server can pass a refused request to a fallback model. The recommendation is to request this by default for `claude-opus-5`, `claude-opus-5-5`, `claude-opus-5-6`, `claude-sonnet-5-5`, `claude-sonnet-5-6`, `claude-fable-5-1` and `claude-fable-5-2`. The feature is in beta, so the Anthropic C# SDK sends it through `client.Beta.Messages` with two properties:

```csharp
Fallbacks = new Default(),
Betas = ["server-side-fallback-2026-07-01"],
```

`new Default()` is how C# writes the API's `"default"` form of server-side refusal fallbacks.